`anthropic.BetaManagedAgentsWebSearchToolConfigParams` configures web search within the agent toolset of Claude Managed Agents in the Go SDK (beta). Wrapped in an `OfWebSearch` entry of the toolset's `Configs` with `Enabled: anthropic.Bool(false)`, it disables the tool. The Go example that connects an agent to GitHub's MCP server uses such an entry alongside a matching one for web fetch, and the agent toolset itself stays in `Tools`.

```go
Tools: []anthropic.BetaAgentNewParamsToolUnion{
    {OfAgentToolset20260401: &anthropic.BetaManagedAgentsAgentToolset20260401Params{
        Configs: []anthropic.BetaManagedAgentsAgentToolConfigParamsUnion{
            {OfWebFetch: &anthropic.BetaManagedAgentsWebFetchToolConfigParams{Enabled: anthropic.Bool(false)}},
            {OfWebSearch: &anthropic.BetaManagedAgentsWebSearchToolConfigParams{Enabled: anthropic.Bool(false)}},
        },
    }},
},
```